**Where a founder's Managed Agents build starts**

Before any interview answer changes the configuration, a founder's agent needs a baseline. A single cloud environment is set up without added packages and with its networking left `unrestricted`. A single agent gets `always_allow` as its permission policy, the whole `agent_toolset_20260401` toolset, and whichever Opus-class model is newest. This baseline for Claude Managed Agents is what the launch-your-agent skill for Claude Code, published in anthropics/launch-your-agent on GitHub, uses for each build.